The `confidence` field in the Claude Security plugin for Claude Code is where uncertainty about a finding is recorded, separately from severity. Its value is a word: `low`, `medium` or `high`. The verification panel's vote clamps it, so only a unanimous panel earns `high`. Any other `high` has already been lowered by the workflow, and if the writer of the report raises it again, `render_report.py` lowers it.